**A candidate missing from many shortlists**

When picking a model for a cost-sensitive job, a team might list Claude Sonnet and Claude Opus models with effort turned up and leave Claude Fable 5.1 off the list. Measured per completed task, though, it can often cost about as much as those models while achieving higher scores. One caveat applies: in this configuration it calls search and retrieval tools less often. The entry to add wherever a smaller model would run at higher effort is Claude Fable 5.1 with effort set to `low`.